An alerting rule at a coffee-subscription company fires on any "not found" response, and its new access-record check trips it constantly. The developer needs to know which of these deserve attention.

For the Access Transparency transparency log (beta, Claude Platform Compliance API), `404` is normal in two cases:

- **No log yet.** Every endpoint returns `404` until the organization's first Access Transparency event creates the log, and the `axt-verify` tool exits `3`.
- **A very fresh event.** An inclusion proof returns `404` when the event was served just before a checkpoint (signed summary) covering it was published. A retry after a short delay is enough.

Escalation is right when endpoints still return `404` more than a few days after the Activity Feed first shows an Access Transparency event, whether or not it carries `transparency_log_leaf_index`, or when an event's proof is still unavailable a day later.